The "Enable Claude Tag in Slack" default sets only what Slack workspaces and channels inherit. Turning it off leaves any stored `enabled: true` in place, so audit every channel and workspace and clear that value on workspaces and unapproved channels. With the Claude Tag API (beta, Claude Enterprise only) and an Enterprise Admin API key in `ANTHROPIC_API_KEY`, this Python request clears it on a workspace:

```python
client = anthropic.Anthropic()

client.beta.organization.claude_tag.slack_workspaces.update(
    "slws_011CZkZnWa7xPc3uJfZe5LgT",
    settings={"enabled": None},
)
```